**A tidy-looking filter that leaks the original text**

To be thorough, Nadia made her output filter set `stdout` to `null` and drop the `code` field altogether. In her next test, Claude quoted the very token the filter was meant to hide.

Her filter is a `PostToolUse` hook on `REPL`, the tool that runs JavaScript in Claude Code's experimental Code Mode. The hook returns a changed copy of `tool_response` as `updatedToolOutput`, and that copy has to keep its shape. The fields `code`, `stdout`, and `stderr` must be strings. The `error` field must be a string or be omitted. If the hook breaks this shape, Claude can get the unredacted output.

Nadia restores `code` and uses strings for the emptied fields, so her `updatedToolOutput` value looks like this:

```json
{
  "code": "(await $`cat notes.txt`.text())",
  "result": "deploy token: REDACTED",
  "stdout": "",
  "stderr": "",
  "toolsUsed": ["Bash"]
}
```